**Letting a tool run exactly as Claude asked (Claude Agent SDK)**

If the user agrees with a tool call and wants nothing altered, the application hands the same input straight back with an allow decision, and the tool runs precisely as requested. Python's `can_use_tool` callback does so with `return PermissionResultAllow(updated_input=input_data)`. The TypeScript `canUseTool` version appears below, with `askUser` standing in for the application's own prompt UI. This unchanged pass-through is the plain approve response.

```typescript
canUseTool: async (toolName, input) => {
  console.log(`Claude wants to use ${toolName}`);
  const approved = await askUser("Allow this action?");

  if (approved) {
    return { behavior: "allow", updatedInput: input };
  }
  return { behavior: "deny", message: "User declined" };
};
```